To see which values a project tag key currently has on its list, a caller of the Claude API's beta organization endpoints sends a GET request that carries the key's ID in the path. The values come back sorted by the lower-case form of each one. The request is `GET /v1/organizations/apps/project_tag_keys/{project_tag_key_id}/values`, and the reference names it List Project Tag Values.